**Q: I'm new to video editing. Beyond cutting bits out, can Claude make my Tella recordings look more finished?**

Yes. Through the Tella connector, which links your Tella video library to Claude, Claude can apply what Tella's Claude marketplace listing calls "Tella's signature polish." On the visual side, that means automatic zooms, camera and screen layouts, backgrounds, blurs, highlights and overlays. For audio, Claude can add background music and sound effects.

The listing names a key feature for this, "Auto-polish," which generates zooms and layouts and adds music, sound effects and overlays. You ask for these touches in plain language while chatting with Claude.